**Q: Which Anthropic TypeScript SDK release introduced the compaction parameter? Was it stable at launch?**

It arrived in version 0.126.0 (2026-09-15), and it was beta. That release added the compaction parameter along with signed compaction blocks, both marked beta.

Two other API additions in 0.126.0 may affect your types. The release added `thinking_mismatch_allowed` entries to `input_transformations`, which was also a beta change. It also added enum types for the workspace data-residency geo fields, and that addition carried no beta label.